Midway through a long interactive Claude Code conversation, Theo drops a new plugin into the folder he launched with `claude --plugin-dir ./plugins`. A message appears, but the plugin isn't active yet.

When an interactive session starts with `--plugin-dir` on a folder of plugins (Claude Code v2.1.265 or later), plugins can be added and removed after startup. An added subfolder loads as a new plugin once its `.claude-plugin/plugin.json` manifest exists, unless its name starts with `.`. Removing a subfolder unloads its plugin. A message appears in the session for each change. Theo hit the exception: if loading or unloading a plugin mid-conversation would invalidate the prompt cache, Claude Code holds the change, and the message says to apply it by running this command:

```text
/reload-plugins
```